# Postmortem: saved articles lost the start of a paragraph

**System.** A drafting service streams long articles from claude-opus-5-5 over the Claude API with Resumable Messages enabled (beta, header `resumption-2026-10-08`). It parses the events itself, shows text live, and stores each response's blocks.

**Symptom.** The live view was correct, but a stored paragraph that should have begun "An index speeds up" began "ex speeds up".

**What the stream sent.** The first response paused after "An ind". A resuming request doesn't continue from the middle of a block. It opens that block again and sends it from the beginning:

```sse
event: content_block_start
data: {"type": "content_block_start", "index": 0, "content_block": {"type": "text", "text": ""}}

event: content_block_delta
data: {"type": "content_block_delta", "index": 0, "replayed": true, "delta": {"type": "text_delta", "text": "An ind"}}

event: content_block_delta
data: {"type": "content_block_delta", "index": 0, "replayed": false, "delta": {"type": "text_delta", "text": "ex speeds up"}}
```

A delta marked `"replayed": true` repeats output that the paused response had returned, and `false` marks new output.

**Cause.** One filter discarded replayed deltas before both the screen and the storage code. That suits the screen, where "An ind" was already visible. It is wrong for storage, because a response's blocks must be built from all of its deltas, replayed or not.

**Second defect found.** The storage buffer was keyed by `index` for the whole turn. Numbering restarts at 0 in every response, so the resumed paragraph, which was index 1 before the pause, collided with an unrelated block at index 0.

**Fixes.**

1. Storage creates a new buffer for each response and appends every delta.
2. The display drops a replayed delta only if it has shown that output before.